`spend.metered` and `guardrail.trace` are two audit events of the Claude apps gateway. `spend.metered` records a request's tokens and its estimated cost, and it applies when spend is logged by group with `admin.billing_group_tag`. `guardrail.trace` records which filter fired, and it leaves out the text that the filter matched. Both are single-line JSON events on the gateway's stderr.